**Q: Zoom RTMS returns status codes 0, 3, 8 and 16 in my logs. What are they?**

The RTMS troubleshooting guide in the partner-built Zoom plugin of Anthropic's knowledge-work-plugins repository defines them as follows:

| Code | Name | Description |
|---|---|---|
| 0 | `STATUS_OK` | Success |
| 3 | `STATUS_INVALID_SIGNATURE` | Invalid signature |
| 8 | `STATUS_DUPLICATE_SIGNAL_REQUEST` | Already connected (signaling) |
| 16 | `STATUS_DUPLICATE_MEDIA_DATA_CONNECTION` | Already connected (media) |

Codes 8 and 16 both report an existing connection and differ in where it exists: 8 refers to signaling and 16 to media. A handshake that fails with status 3 points to incorrect signature generation.